`inferenceAnthropicApiKey` is a string key in the managed configuration of Claude Desktop on 3P, available since version 1.8089.0 and labeled **Claude API key** in the app. It holds the static key for the Claude API when `inferenceProvider` is `anthropic`. A static key ends up on every device, and any API key of a Claude Console workspace can access the files uploaded to that workspace. For that reason, create the key in a workspace that is used for nothing else.